Judging an AI's work critically means looking at more than the output, because its processes and its behavior are also subject to evaluation. The Claude Academy course "AI Fluency: Framework and foundations" teaches learners to assess all three and to refine the results they get. That refinement runs through what the course calls the Description-Discernment loop, named after the Description and Discernment competencies of its 4D framework.